A fitness-coaching app charges each gym's Claude organization and sorts failures by searching the error text for words like "limit". The developer wants a proper field to branch on.

On `/v1/messages`, a refusal in Claude Platform OAuth linked billing (beta) carries a code in `error.details.error_code`:

```json
{
  "type": "error",
  "error": {
    "type": "billing_error",
    "message": "...",
    "details": {
      "error_code": "linked_organization_spend_limit_reached"
    }
  }
}
```

The app can branch on that value, and it can read the request ID from the `request-id` response header for its logs.

Two kinds of failure need another branch. The linked billing `401` and `503` errors have no error code, so on `/v1/messages` you match them on the HTTP status together with `error.type`. A handler that assumes a code is always present would miss them.